Someone whose company has both a first-party Anthropic organization and a Claude Platform on AWS organization can look at the bottom-left of the Claude Console sidebar after signing in. A sign-in that came through the AWS Console puts the console in the scope of the Claude Platform on AWS organization, and that corner shows an indicator reading **Account managed by AWS**.